Verification cadence for the Access Transparency transparency log (beta, Compliance API) should be at least once a day, and an hourly schedule is reasonable. Pair the schedule with durable storage for the last checkpoint you verified, meaning the signed statement of the log's size and root hash. A job that has this saved checkpoint can establish that the log has stayed consistent ever since you started watching. A job that has lost it, or never kept it, learns only that the log is consistent today.